The imaging assay in a master's student's project keeps giving inconsistent readings. He already has a likely repair in mind and wonders whether alternative routes are worth discussing at all.

Under the scientific-problem-selection skill, Claude is told to bring them up regardless. The skill belongs to the bio-research plugin in Anthropic's anthropics/knowledge-work-plugins repository, and its option for troubleshooting a current project contains this instruction: "Always include workarounds that might be useful whether or not the problem can be fixed easily."

The instruction does not depend on how hard the problem is. After the student states the project's goal, what went wrong and his ideas for fixing it, Claude's guidance should cover workarounds even if his repair looks simple. The same troubleshooting workflow includes Skill 7, Problem Inversion, which supplies strategies for navigating around obstacles.